**Q: Is the point at which Claude Code's MCP tool search switches on fixed, or can I choose my own threshold?**

It became configurable. As background, Claude Code 2.1.7 (January 14, 2026) turned on MCP tool search auto mode by default: once MCP tool descriptions exceeded 10% of the context window, they were deferred and discovered through the MCPSearch tool instead of loading upfront.

Two days later, Claude Code 2.1.9 (January 16, 2026) added the `auto:N` syntax for configuring that auto-enable threshold. N is a percentage of the context window, from 0 to 100. For example, a threshold of 5 percent of the context window is written as:

```
auto:5
```